How far down should the thinking dial go? A solo developer of a résumé-feedback tool built on the Claude API has an eval and has already lowered the setting once, and she has no rule for when to quit other than hitting the bottom.

In an eval-driven cost-reduction search, that dial is Claude's effort, and the stopping rule is tied to the eval's noise band, the range within which a difference in results cannot be told apart from run-to-run variation. Effort cuts stop inside the noise band. Going lower has a worsening trade, because each step down saves less while variance grows. To apply the rule she compares aggregate results over multiple runs and looks for non-inferiority to her current configuration. Reading single résumés that passed or failed will mislead her, since failures at lowered effort move between runs.